A reply drafted by a support bot running on Claude may contain details that identify a person. What should happen to those details? Anthropic's recommendation is to take them out of the response, leaving them in place solely where they are explicitly required and their inclusion has been authorized. Information of this kind is called personally identifiable information, or PII, and removing it from responses belongs to the guardrails recommended for customer service chatbots.